To tidy an admin view, the maker of a tabletop-adventure generator collapses rows whose numbers are identical. Two Claude Opus rows have merged into one, and the view now suggests a single pool.

Matching numbers do not make two rate limit groups the same. The Rate Limits API returns one entry per group from `/v1/organizations/rate_limits`. In an example response, "Claude Opus 5.5" (`rlg_01Hq7YkP3mZ9dTwRx4cVbN2s`) and "Claude Opus 4.x" (`rlg_01Kd5wMv8nSq2LcXy6tRfJ4b`) are separate entries, and each carries this list:

```json
[
  { "type": "requests_per_minute", "value": 4000 },
  { "type": "input_tokens_per_minute", "value": 10000000 },
  { "type": "output_tokens_per_minute", "value": 800000 }
]
```

The first covers `claude-opus-5-5` and `claude-opus-5-6`; the second includes `claude-opus-4-5` through `claude-opus-4-8`. Rows should be keyed on the group `id`. These figures are samples from one response, so the view should show what the organization's own call returns, made with Admin API credentials.